Priya maintains an internal training portal written in plain JavaScript, and she has been asked to add a video room. She learns best by cloning a project and reading it, so she needs the exact GitHub address of an example close to her setup.

Zoom keeps sample repositories for its Video SDK UI Toolkit, a set of ready-to-use video components, with one repository per web framework:

- React: `zoom/videosdk-zoom-ui-toolkit-react-sample`
- Angular: `zoom/videosdk-zoom-ui-toolkit-angular-sample`
- Vue.js: `zoom/videosdk-zoom-ui-toolkit-vuejs-sample`
- Vanilla JS: `zoom/videosdk-zoom-ui-toolkit-javascript-sample`

Her portal uses no framework, so the Vanilla JS sample fits, at https://github.com/zoom/videosdk-zoom-ui-toolkit-javascript-sample. Its name uses `javascript` and not `vanilla`, and the Vue.js name is spelled `vuejs`. These four repositories are listed in the UI Toolkit reference of the Zoom plugin in anthropics/knowledge-work-plugins.